# Briefing for a new Claude for Government tenant administrator

A Claude for Government tenant contains organizations, and the tenant administrator works above them. Several releases in autumn 2026 shaped what that work involves.

**Deciding what organizations may override.** The first time you set **Telemetry endpoint**, **Telemetry headers** or **Connectors** on the tenant Config page, you must choose whether organizations may set their own value. Release 2026.10.14.1 made the choice required. For **Connectors** it was new altogether, as that setting had not offered it earlier. Settle the answer before you open the page.

**Handing over ownership.** Release 2026.09.29.1 enabled tenant administrators to grant the Primary Owner role and to remove it. The condition is that the organization doesn't manage its own billing account.

**Watching registered domains.** When Anthropic staff change the tenant's registered domains, the tenant's admins receive an email. It lists the domains as they stood before the change and as they stand after it. Release 2026.09.24.1 added this message.

**Knowing where new members land.** A seat tier determines a member's allowed models and spend limit. Self-managed seat tiers gained a **New members start here** option in release 2026.10.01.1, with which an admin picks the tier that new members begin on. Release 2026.11.05.1 later added the option to Anthropic-managed seat tiers, where, while it is on, new members in no mapped group start on that tier or get no seat.